**Briefing: how Claude connects to the legal technology stack**

*The premise.* Anthropic's guide "Claude for the legal industry" identifies agentic AI as the technology now accelerating repetitive legal workflows. It describes agentic AI as systems that act on the work rather than just answer questions about it. The guide adds that in drafting, research, diligence and matter management, the industry has historically been quick to take up technology that drives productivity this way.

*The stack.* Legal work, as the guide describes it, runs on a broad stack: contract lifecycle systems, research platforms, document management, e-discovery and data rooms. Firm-specific precedents and house style sit on top of those systems.

*The building blocks.* Anthropic says Claude connects to all of it through three building blocks, each with its own job.

| Building block | What it does |
|---|---|
| MCP (Model Context Protocol) connectors | Bring matter data into Claude |
| Practice-area plugins | Bundle the workflows lawyers run most often |
| Open-source ecosystem | Lets in-house teams and firms extend Claude to match how they practice |

*The products.* The building blocks are a separate list from the Claude products that legal teams and law firms can use, of which the guide also names three. Claude handles chat and research. Claude Cowork covers matter-level work across files and apps. Claude for Microsoft 365 serves the time lawyers spend in Word, Excel, PowerPoint and Outlook.